**There's an `at capacity` line in my Claude Enterprise MCP tunnel client log. That always means trouble, right?**

There is one exception. An older `at capacity` line from a Helm pod that shows `2/2` under `READY` doesn't call for the capacity troubleshooting. Any other `at capacity` line in the `tunnel-client` log sends you to the case "The tunnel is at capacity." While you're looking at pod status on Helm, note whether a pod stays below `2/2`; for that, follow "A rollout doesn't finish." These checks apply to research preview tunnels in claude.ai only on release 3.0.0 or later.